**Withdrawing Claude's permissions to post in Teams**

The head of a customer support group is glad that agents ask Claude about work content, but she wants every Teams message typed by a person. She asks Diego, the Microsoft Entra administrator, what allows Claude to post.

Through the Microsoft 365 connector, Claude needs three Microsoft permissions to start chats and send messages in Teams:

* `ChatMessage.Send`
* `ChannelMessage.Send`
* `Chat.Create`

Diego can revoke them, like any other permission the tenant approved. In the Microsoft Entra admin center, he opens **Enterprise applications > M365 MCP Server for Claude > Permissions** and revokes each one on the **Admin consent** tab. People on the **User consent** tab keep their own grants, which he removes with Microsoft Graph or PowerShell.

A tool that needs a revoked permission can fail with an error. On Team and Enterprise plans, setting it to **Blocked** in Claude keeps Claude from trying it.